**Structured output came back fine without an accumulator, so why not now?**

*A developer porting an extraction job asks:* My PHP job defines `Person` as a `StructuredOutputModel`. I moved it to streaming with the Anthropic PHP SDK and assumed `$message->parsedOutput()` would hand me a `Person`. What I get is `null`. Did the request fail?

*Answer:* A `null` there doesn't signal failure. On a message assembled by `MessageAccumulator` (the SDK helper that turns stream events into one complete message), `parsedOutput()` is always `null`. Build the object yourself from the text block: decode its JSON into an associative array, then pass that array to your model class.

```php
// $block is the text block of the accumulated message
$person = Person::fromArray(json_decode($block->text, true));
```

Replace `Person` with whichever `StructuredOutputModel` class you use.